**Q: I named my MCP server after its address, `localhost:8080`, because it was easy to remember. Claude Opus 5.5 was happy. Claude Opus 5.6 gives me a 400. Why?**

The colon is the problem. With the MCP connector, Claude Opus 5.6 returns a 400 error for some server names that Claude Opus 5.5 accepts, and `localhost:8080` fails because it contains a colon.

Rename the server. A short name made of ASCII letters, digits, hyphens, and underscores, such as `local-dev_8080`, needs no change for Claude Opus 5.6. For any name outside that pattern, send a test request to Claude Opus 5.6, and rename the server if the API rejects it.